**Quick one: how are dated model IDs spelled on Claude Models on Google Cloud (Anthropic managed)? `@` or hyphen?**

Hyphen. For models earlier than Claude 4.6, Claude Models on Google Cloud (Google managed) puts an `@` in front of the snapshot date, and Claude Models on Google Cloud (Anthropic managed) puts a hyphen in the same spot. The rest of the ID is unchanged. With Claude Haiku 4.5 as the example:

- Google managed: `claude-haiku-4-5@20251001`
- Anthropic managed: `claude-haiku-4-5-20251001`

If you're migrating from the Google managed offering, make this substitution everywhere your code names a model earlier than Claude 4.6. Model IDs are one of the two things in SDK Messages API calls that need attention in the move. The other is whether the new offering supports each feature you use.